`additionalRedirectReferrerHosts` is a string of space-separated hostnames in the `inferenceIdpOidc` object of Claude Desktop on third-party (3P), available since version 2.7032.0. The app accepts the authorization URL's host as the referrer of the sign-in callback, and this attribute lists further hosts that it also accepts. If the app rejects the callback because of its referrer, the app log names the rejected host. Add that hostname to the attribute.